The head of finance operations at a large manufacturer is evaluating ways for his analysts to make their own tools. He has two questions. Do business teams like his actually use such a platform in big companies, and does it cover the whole application or only the screens?

Base44's listing in the Claude Marketplace speaks to both. According to the listing, Base44 is an app-building platform used by sales, HR, finance, operations and other teams in big organizations to create and ship custom internal tools on their own. Finance is named directly among those teams. On scope, the listing says "frontend, backend, database, and integrations included," so by its account a tool made on Base44 comes with the interface, the logic behind it, the data storage and the connections to other systems.